**Adspirer Retail Ads: Measurement and Diagnosis**

Adspirer Retail Ads is a plugin in the Claude plugin marketplace on claude.com. It lets a user run retail media, meaning advertising placed on retailers' own platforms, from Claude. The listing names two platforms: Amazon Ads and Walmart Connect. The plugin works through Adspirer's hosted Retail Ads MCP server. MCP stands for Model Context Protocol, a standard for connecting an AI application to outside tools and data.

Part of what the plugin does is measurement. According to its marketplace listing, it reports on four figures:

- **ACoS** (advertising cost of sales), which expresses ad spend as a share of the sales credited to the ads.
- **ROAS** (return on ad spend), which expresses those sales relative to the amount spent.
- **Spend**, the money paid for advertising.
- **Attributed sales**, the sales credited to the advertising.

The first two figures are ratios built from the last two, so the four describe the same activity in both absolute and relative terms.

Another part is diagnosis and research. The listing says that Adspirer Retail Ads can find products and search terms that are wasting spend. It also says that the plugin can research shopper keywords. These functions answer different questions from the reports. A report shows how much was spent and what sales were attributed to it, waste detection points to the particular products and search terms where money is being lost, and keyword research looks at the words that shoppers use.